**Retrying activation after fixing your setup**

Three things come before a second try at activating a customer-owned Google Cloud Storage bucket that failed one of Anthropic's checks for Enterprise Frontier Safeguards (beta). First, do what each `message` in `error.details.failed_checks` asks. Second, hold off for 10 minutes if the fix involved another `terraform apply`. Third, confirm the target: if a `message` called for new External Storage, meaning a new Anthropic record of the bucket, activate that one rather than the old. You can recognize this situation in the Claude Admin API by a 400 error with `error.details.error_code` equal to `storage_verification_failed`.